**One link for readers with and without the app**

An IT administrator, Beatriz, is emailing her developers a link to start working with Claude Code. Some have Claude installed on their phones and some don't, so she had planned to include two links with instructions for picking one.

A single universal link covers both groups. The Code routes that the Claude mobile apps for iOS and Android handle through the `claude://` scheme are also reachable through web addresses of the form `https://claude.ai/code/...`, called universal links.

What happens on a tap depends on the device. If the Claude app is installed, the operating system opens it. Otherwise, the link opens in the browser. Beatriz can therefore send the `https://claude.ai/code/...` form to everyone. Her developers still need Claude Code access on their accounts.